**Q: My tool runner uses a message thread with Claude Sonnet 5.6. If the fallback models weren't tried, the API would throw an error, right?**

Not necessarily. On a message thread with Claude Sonnet 5.6 or Claude Opus 5.6, the Claude API might skip the server-side fallback models without any error and return the refusal. Message threads are the Messages API beta (header `message-threads-2026-08-12`) that stores a conversation on the server so later requests send only new messages, and setting `fallbacks` on one doesn't guarantee a fallback attempt for those two models.

To have the fallback models tried, send the full conversation in a request with no `thread` field. Since your tool runner uses a thread, turn the thread off there.